**If I click Rotate token for my MCP tunnel now, the old token keeps working for a while, right? I was planning to update Kubernetes tomorrow.**

Don't wait, because the old token has no grace period. For Claude Platform MCP tunnels (research preview), clicking **Rotate token** in the Claude Console makes the current token invalid immediately.

In a Helm deployment without programmatic access, a risky window lasts until the `mcp-tunnel-token` Secret holds the new value and the rollout has finished. A pod that restarts in that window with the old token, whether from eviction, a node drain or an OOM, is unable to reconnect. Update the Secret soon after you click. If your availability requirements are stricter, use programmatic access, where the Anthropic Helm chart performs the rotation atomically.